An estimator is about to forward a quote file to a buyer and wants to be sure his shop's hourly rates and margin are not sitting inside it.

Under Claude for Manufacturing's shared reply rules, the customer's file holds only what the sendable block holds. Internal figures, meaning hours, rates, margin and the cost build-up, go in their own file, the internal cost sheet, and never into the customer's.

File names tell the two apart. Each is named for what it is plus its reference, and the skill names each file in the reply:

```
quote-Q-EXAMPLE-MEDICAL-4402A-01.docx
cost-sheet-Q-EXAMPLE-MEDICAL-4402A-01.xlsx
NCR-2026-0141.docx
```

The first two share one quote reference. He forwards the `.docx` quote and keeps the `.xlsx` cost sheet in-house. The third shows the same pattern for an NCR, a nonconformance report.